Some applications want to respond differently to clear threats and to borderline content: block the worst queries on the spot, and have a person look at users who repeatedly submit medium risk ones. A yes-or-no verdict gives only two outcomes to act on. Asking Claude to sort messages into several graded categories makes the aggressiveness of moderation adjustable. This approach on the Claude API is moderation with multiple risk levels.